**Output token limit handling in Claude Code 2.1.0**

Claude Code 2.1.0, released January 7, 2026, changed what happens when a response reaches the output token limit, the cap on how many tokens a single response can contain. Before that release, a response cut off by the limit produced an error message. In version 2.1.0, Claude began continuing the response automatically instead of showing that error. Running `claude --version` shows which Claude Code version is installed.